**We've used Claude's Code Review for a while, and I'd like the most careful review it can give. My understanding is that Deep only takes more time and the cost stays the same as the other levels. True?**

No, Deep raises the cost as well as the time. Anthropic's Claude changelog describes Deep as "the most thorough pass, which takes the longest and costs the most". That comparison is among the three review levels of Claude's Code Review, which are Quick, Standard and Deep, and which let Owners choose how thorough a review is. Deep is the right pick for maximum thoroughness, but it is both the slowest and the most expensive of the three. Standard, the default level, balances depth, speed and cost instead.